Picture code that streams a Claude response with the Anthropic SDK, opens an OpenTelemetry span for each chunk it handles, and breaks out of the loop after finding what it needs. The chunk spans land next to the SDK's request span as siblings, and one enclosing span of your own, covering the call and the loop, keeps them together with the request. Breaking out also requires closing the stream, since the request span ends only on a full read or a close. That request span is `anthropic.messages.create`.